**Will a Bedrock deployment give our developers every Claude Code feature?**

*I assumed the provider only changes the invoice. We want Remote Control and the Chrome extension too.*

It changes more than the invoice. Five Claude Code features require a Claude subscription: cloud sessions, cloud scheduled tasks, Code Review, Remote Control, and the Chrome extension. The two you named are both on that list, so Amazon Bedrock alone won't cover them. The same holds for deployments through Claude Console, Google Cloud's Agent Platform, or Microsoft Foundry. With any of those four providers, plan ahead for whether your developers also need Claude for Teams or Enterprise seats.